An IT administrator is preparing machines for three developers who want to watch security scans full screen. One has a Linux workstation, one has a MacBook, and one works inside WSL 2.

Only the Linux workstation qualifies. The full-screen view of the Claude Security plugin for Claude Code, started with `claude-security --tui`, needs the `claude-security` command on Linux or Windows. The command does not run on macOS, and WSL 2 is not supported.

The view also needs Node.js 18 or newer on the `PATH`, which the administrator can check like this:

```
node --version
```

Version 18 is the minimum, but the administrator should install 22.13 or newer where possible, because the permission model in that version is more complete.